Ravi's reporting script already produces a signed JWT, but he hasn't worked out how that turns into permission to query a FHIR server. In SMART Backend Services, the SMART on FHIR flow for automated systems without user interaction, the JWT is an assertion that the client exchanges for an access token. The fhir-developer skill in Anthropic's Claude for Healthcare plugin shows the exchange in smart-auth.md:

```python
response = requests.post(TOKEN_ENDPOINT, data={
    "grant_type": "client_credentials",
    "scope": "system/*.rs",
    "client_assertion_type": "urn:ietf:params:oauth:client-assertion-type:jwt-bearer",
    "client_assertion": assertion
})
token = response.json()["access_token"]

headers = {"Authorization": f"Bearer {token}"}
patients = requests.get(f"{FHIR_BASE}/Patient", headers=headers)
```

The POST goes to the token endpoint with a system scope; `system/*.rs` means read and search on all resources. The returned token, rather than the JWT assertion, goes into FHIR requests as `Authorization: Bearer <token>`.